**I've shipped a few SDK integrations before, but I'm fuzzy on Zoom's setup. What calls does the Zoom plugin's macOS Video SDK example make to prepare the SDK and enter a session, and where does the delegate go?**

Once it has a token, the macOS Session Join Pattern in the Zoom plugin (anthropics/knowledge-work-plugins) does two setup steps before joining. It initializes the SDK with `initParams`, then assigns the current object as the SDK's delegate. The join call follows:

```swift
try videoSDK.initialize(with: initParams)
videoSDK.delegate = self

try videoSDK.joinSession(
  sessionName: sessionName,
  userName: userName,
  token: token
)
```

So the delegate is set between initialization and joining. `videoSDK.joinSession` takes three arguments: the session name, the user name, and the token fetched earlier in the function. Both the initialize and join calls are marked with `try`.